The "During development" checklist in Anthropic's Complete Guide to Building Skills for Claude sets naming and format rules. The skill folder is named in kebab-case, meaning lowercase words joined by hyphens. The file must be spelled exactly SKILL.md, and its YAML frontmatter needs --- delimiters. The name field is kebab-case with no spaces and no capitals, the description covers WHAT the skill does and WHEN to use it, and no XML tags (< >) appear anywhere.

```yaml
---
name: skill-name-in-kebab-case
description: What it does and when to use it. Include specific trigger phrases.
---
```